**Failure categories in auto mode's `temporarily unavailable` message**

When the classifier model behind Claude Code's auto mode is unavailable and Claude Code can determine the kind of failure, it adds a category in parentheses after `temporarily unavailable`:

```text
<model> is temporarily unavailable (rate-limited), so auto mode cannot determine the safety of <tool> right now
```

There are five categories: `(rate-limited)`, `(overloaded)`, `(server error)`, `(timed out)` and `(connection failed)`. Check your connection if `(timed out)` or `(connection failed)` repeats. Before v2.1.229, the message never named a category.